**Giving Claude the data team's definitions**

At a regional hospital supplier, Marcus leads a small data team that has spent a long time agreeing on how each figure is calculated and who may see it. Colleagues have started asking Claude about company data, and he wonders how Claude could use what his team has already worked out.

Omni Analytics, an AI analytics platform in the Claude Marketplace, addresses this through a connection to Claude. According to Omni's listing, connecting to Omni brings the metrics, context and permissions managed by the data team directly into Claude. Omni's semantic model, the governed description of the organization's data, then becomes Claude's knowledge of that data. Omni states the purpose as enabling secure, governed and consistent analytics workflows across the organization. For Marcus, the step is to connect to Omni so that Claude draws on his team's model.